`user.custom_tool_result` is the event a Claude Managed Agents (beta) client sends to answer a custom tool call. It goes through `client.beta.sessions.events.send`. The `custom_tool_use_id` field takes `event.id`, the ID of the `agent.custom_tool_use` event being answered, and `content` holds a text block with the tool's output. In Python, with `result` as that output text:

```python
client.beta.sessions.events.send(
    session.id,
    events=[{
        "type": "user.custom_tool_result",
        "custom_tool_use_id": event.id,
        "content": [{"type": "text", "text": result}],
    }],
)
```